While testing her company's required startup script, a security analyst named Hye-jin clicks a link that opens Claude Code in a fresh terminal. The script's log stays empty, even though `CLAUDE_CODE_PROCESS_WRAPPER`, the variable that names a corporate launcher, is set.

The link was a `claude-cli://` deep link, and a session opened that way starts in a new terminal without the launcher. What she can do is keep deep links from opening sessions for new users, by setting `disableDeepLinkRegistration` to `"disable"` before a user first runs Claude Code:

```json
{
  "disableDeepLinkRegistration": "disable"
}
```

Timing matters. The setting doesn't remove a handler that is already registered, so for a user who has one, such as Hye-jin herself, deep links keep opening sessions. It belongs in place before new staff launch Claude Code for the first time.